Notes saved by a moving company's quoting agent are piling up by the hundreds each week, and the developer wants a maintenance plan before anything breaks.

The notes sit in a Claude Managed Agents memory store (beta), which carries information between sessions and is limited to 10,000 memories. Once a store is full, writes to new memories fail. Four practices help stay well under the limit and recover gracefully on reaching it:

1. **Use small, focused stores**, since each store has its own limit.
2. **Condense or prune before the store fills.** Delete stale memories, or run a dreaming session, which consolidates fragmented content into a separate new store.
3. **Attach a fresh store** when the old one outgrows its useful scope, keeping the original attached as `read_only`.
4. **Grant `read_write` only to sessions that add memories**, which makes the origin of growth easier to track.